Working with data contracts from an AI assistant is among the uses given on the Claude marketplace page for the Collibra plugin. Four tools in Collibra's MCP server cover this area. The manifest pair is `pull_data_contract_manifest` and `push_data_contract_manifest`, and the remaining two are `init_data_contract` and `list_data_contract`, both spelled with "contract" in the singular.